**I put `"defaultMode": "auto"` in my repo's `.claude/settings.json`, assuming any mode works there. Claude Code seems to ignore it. Is that a bug?**

It's by design. Setting `permissions.defaultMode` in a project's `.claude/settings.json` is the right way to choose the starting permission mode for every terminal session you start in that project, but two values aren't honored there: `auto` and `bypassPermissions`. Any other value works, for example `plan`:

```json
{
  "permissions": {
    "defaultMode": "plan"
  }
}
```

For auto mode on a particular session, launch with `claude --permission-mode auto`. The project file also has no effect on conversations started by the Claude Code VS Code extension, which doesn't read project settings when picking the starting permission mode.